The permission rule evaluation order in Claude Code is `deny`, then `ask`, then `allow`. The first match decides, and how specific each rule is makes no difference. Consider these settings:

```json
{
  "permissions": {
    "deny": ["Bash"],
    "allow": ["Bash(npm run *)"]
  }
}
```

An `npm run` command matches the broad `deny` rule first and is blocked, even though the `allow` rule describes it more precisely.